**What DNS addresses do the sandbox startup checks cover?**

*My self-hosted Claude Managed Agents sandbox on Kubernetes won't start and names an IP I don't recognize, 169.254.20.10. Is there a list of what it probes?*

That address is NodeLocal DNSCache. With `egress.mode` set to `closed` or `gateway`, a sandbox tests these node and cloud DNS addresses on TCP port 53, and doesn't start if it can connect to one:

| DNS service | Addresses |
| --- | --- |
| NodeLocal DNSCache | `169.254.20.10` |
| Google Cloud's DNS | `169.254.169.254` |
| Amazon VPC's DNS | `169.254.169.253`, `fd00:ec2::253` |
| LocalDNS on Azure Kubernetes Service (AKS) | `169.254.10.10`, `169.254.10.11` |
| Azure's DNS | `168.63.129.16` |

Match the address after `refusing to start: this pod can still reach` in the `worker` log against this table.